Four `Registered tunnel connection` lines in the log of cloudflared, the outbound tunnel agent, are what to wait for before retrying a failed call through an Anthropic MCP tunnel. A request can fail if it is sent before registration completes or during a rolling update. The mcp-tunnels plugin identifies this case by two signs together: the caller receives HTTP 502, and the mcp-proxy log contains no `request started` entry.